**How to follow the "Cowork for Nonprofits" webinar with your own report**

Cowork is Anthropic's name for Claude working on jobs that a user hands off to it. "Cowork for Nonprofits" is Anthropic's on-demand webinar about it, and it runs for one hour. These steps match what Anthropic says the session covers.

1. **Pick a recurring report.** Anthropic asks attendees to come with a report that their team rebuilds every month, so that they can learn how Cowork can build it for them.

2. **Watch the build.** During the hour, a real nonprofit deliverable is built live with Cowork.

3. **Learn the setup.** The webinar teaches how to set up a job that Cowork can finish on its own. That setup has three parts: choosing which files to give Cowork, describing the deliverable, and checking Cowork's work.

4. **Make it repeat.** The deliverable built in the session is put on a schedule, so that next month's version is ready before anyone asks. The Cowork feature used for this is scheduled tasks, which according to Anthropic turn a one-time build into a recurring one.

5. **Apply it to similar documents.** Anthropic's webinar page names board packets, funder updates and monthly reports as deliverables that assemble themselves once they are set up as scheduled tasks.